**Request paths, workspace filters and skills analytics in Python**

Middleware that needs the path of a request can read `APIRequest.path`, and a workspace listing can be narrowed by user profile with the `user_profile_ids` filter. Organization skills analytics carry a plugin identifier in `plugin_id`. Workspaces have an error code for storage capacity named `storage_capacity_reached`, and failures of the eligibility list methods have typed errors. The Anthropic Python SDK shipped these five changes on 2026-12-07 as part of version 2.18.0.